# How Claude Code settles name clashes between skills

A skill in Claude Code is a folder containing a `SKILL.md` file of instructions, and you invoke it by typing `/` and its name. Skills can be stored in several places, so two of them sometimes share a directory name. Claude Code ranks some of these clashes and keeps both skills in others.

## Ranked locations

Enterprise skills (in the managed settings directory), personal skills (in `~/.claude/skills/`) and project skills (in a repository's `.claude/skills/`) form a ranking. Enterprise outranks personal, and personal outranks project. A developer with `deploy` in both the home directory and the project gets the personal version from `/deploy`.

## Locations that coexist

A nested skill sits in a `.claude/skills/` folder inside a subdirectory, as is common in a monorepo. A nested skill and a root skill with the same name both remain usable:

```text
.claude/skills/deploy/SKILL.md            -> /deploy
apps/web/.claude/skills/deploy/SKILL.md   -> /apps/web:deploy
```

The short form runs the root skill. The directory-qualified form runs only the nested skill, and its description states which directory it covers. Typing `/deploy` does not shut the nested skill out: Claude Code also shows Claude the directory-qualified variants and tells it to invoke the one whose directory holds the files being worked on. Work inside `apps/web/` therefore still gets the web-specific procedure.

In a session started above `apps/web/`, the nested skill loads the first time Claude reads or edits a file there. That loading doesn't happen while the sandbox is on, or until you restart after turning it off.

Plugin skills coexist too. They carry a namespace, `/plugin-name:skill-name`, so a plugin's `deploy` loads alongside a `deploy` from an enterprise, personal, project, nested or added-directory location.